Claude for Word can revise contract language as well as review it. An example prompt for this Microsoft Word add-in, available on Pro, Max, Team, and Enterprise plans, is "Make the indemnification mutual and insert our standard fallback language." With tracked changes mode on, the edits appear as revisions to accept or reject in Word's native review pane. Review them before accepting, and confirm that the new wording matches your firm's playbook and standard positions.